**Which value `tags.claude_apps[<key>]` reports**

`tags.claude_apps[<key>]` is a tag grouping for `group_by[]` on the Claude API's beta endpoint `GET /v1/organizations/analytics/cost`. For usage with no `claude_project_id`, it shows the value set on the chat or session. For usage in a claude.ai Project, it shows the Project's value, and that is null if the Project has no value for the key. A value set on a chat or session while it is in that Project may or may not count.